# Design note: which linking errors deserve a retry

A team that links cloud accounts in the Claude Platform Verification Portal benefits from a rule for when to repeat an attempt. The four cases below each need a different one. The Azure rules apply to a subscription that verified but didn’t link, and only when your own customers don’t use Claude through your product.

**Never retry.** “This account is already linked somewhere else” is not changed by repetition, because an account can be linked in only one place at once. Look for the link in your other organizations, and go to the account team or Anthropic support to have it moved. The Azure message “This subscription couldn’t be linked” has no retry step either: give the subscription ID to the account team.

**Retry once.** The Azure message “Claude usage in this subscription is already linked somewhere else” resembles the first one but is handled differently. Link the subscription once more, and contact the account team if you see the message again.

**Retry after a change.** For “No Claude usage found in Microsoft Foundry for this subscription”, check that Claude is really used in that subscription. A subscription with no Claude model deployed needs a deployment, followed by another link attempt. In any other case, the account team is the next stop.

**Retry after a check.** With “Admin access needed”, **Try again** is the right click when two conditions hold: you’re signed in to the organization that you want to link from, and your role can link accounts. In the wrong organization, reopen the portal in the right one. Without the role, hand the task to someone who has it.